`ant profile activate default` makes `default` the active profile of the Claude Platform `ant` CLI again. The active profile is the one used by any command that doesn't name a profile. Running this is useful right after `ant auth login --profile other-ws`, since that sign-in leaves `other-ws` active. Follow it with `ant auth status` to confirm the profile and workspace now in effect.

```bash
ant profile activate default
ant auth status
```